**Q: We're just getting our team started on TRES. Does the Claude Code plugin have anything for reports, contacts and initial setup?**

It does. The known-skills table in `tres-request-skill-update`, the TRES Finance plugin's feedback skill, lists several. For reports, `tres-report-analyzer` analyzes TRES report XLSX exports and `tres-report-advisor` recommends the right TRES report. For contacts, `tres-export-3rd-party-contacts` exports unidentified counterparties to XLSX and `tres-import-contacts` imports contacts from CSV/XLSX. For setup, `tres-onboarding` handles full entity onboarding by orchestrating sub-skills, `tres-settings-management` covers org and platform settings, `tres-wallets-upload` handles wallet onboarding, and `tres-upload-tx-header-validation` validates header naming in bulk transaction CSV files.